**Q: Nobody at our company can see a certain connector in Claude Enterprise, whatever role they have. Why?**

That pattern points to the organization gate. Claude Enterprise controls connectors (links from Claude to other applications) at three gates, and the organization gate decides whether a connector is available in your organization at all. While it is closed, the connector is invisible to everyone regardless of role, so adjusting roles won't make it appear. An Owner or Primary Owner sets this gate, so one of them has to add the connector to the organization. After that, the group's role must include the connector and, by default, each member must connect their own account before Claude can reach the data.